**Tracing an unexpected workspace on a federation rule**

Two tools help when a federation rule turns out to be enabled somewhere your Terraform configuration never mentioned. For who did it, consult the Compliance API, which records each outside enabling or disabling of a rule and its author. For what changed, look at the rule's `workspace_ids` attribute before the next `terraform apply`, since that apply stores the new list in state and no plan shows the difference afterward. With the Anthropic Terraform provider, the command that displays it is `terraform plan -refresh-only`.